Before filing a fraud complaint, a plaintiff's lawyer wants to lay out each thing she must prove, set her support beside it, and see where she has nothing yet. Down the hall, a patent litigator wants a second look at a table comparing a patent with a rival's product.

Both needs fit claim-chart, part of the Litigation Legal plugin in the Claude marketplace. It builds or reviews an element chart, which breaks a claim into its parts. One form is the patent claim chart, for infringement, invalidity, or review. The other is a civil element chart for any cause of action or defense. According to its listing, every cell is pin-cited, meaning that it cites a precise location, and the tool includes gap detection. She would ask it to build a chart; he would ask it to review one.